**Pushed authorization request body for Linked billing**

The pushed authorization request passes a customer approval's details from your back end to `https://auth.claude.com/v1/oauth/par` in Claude Platform's Linked billing beta. Its JSON body carries twelve fields. `redirect_uri` is your registered redirect URI, `code_challenge` is made from the PKCE code verifier, and `client_assertion` is a JWT for your app's **Expected audience**. The uppercase values are placeholders, and the IDs and redirect URI are samples.

```json
{
  "response_type": "code",
  "client_id": "clid_01ABcDeFgHiJkLmNoPqRsTuV",
  "redirect_uri": "https://app.example.com/claude/billing/callback",
  "scope": "billing:attribution",
  "connection_type": "organization_shared",
  "connection_auth_target": "platform",
  "user_profile_id": "uprof_01HV9Z",
  "state": "YOUR_STATE",
  "code_challenge": "YOUR_CODE_CHALLENGE",
  "code_challenge_method": "S256",
  "client_assertion_type": "urn:ietf:params:oauth:client-assertion-type:jwt-bearer",
  "client_assertion": "YOUR_CLIENT_ASSERTION_JWT"
}
```